How large can one upload be, and how much can be kept in total? A developer building a document assistant for a construction firm needs both answers before designing the upload screen, because site managers sometimes bundle whole tender packages into a single PDF.

Claude Platform's Files API, which stores files for use in Messages API requests, has two storage limits. A single file can be at most 500 MB. Total storage is 1 TB per organization, so the ceiling applies to the organization's files together.

The upload screen can therefore reject anything over 500 MB before calling `client.files.upload` in the TypeScript SDK (0.119.0 or later, no beta header). To track the 1 TB total, the app can add up the `size_bytes` value that each upload returns. Files stay until they are deleted or reach an optional expiry.